After buying a smaller competitor, a fitness-coaching company wants to continue the acquired app's saved training conversations under its own API credentials. Both apps run on Claude Opus 5.6, each in a separate organization on the Claude API.

Replaying those conversations under the parent's organization would lose the reasoning in them. Claude Opus 5.6's thinking blocks work only in the account that produced them or in a linked one, and the API drops them anywhere else. On the Claude API, "account" means the organization.

The immediate fix is routing. The developer records which organization produced each stored conversation and replays it through that same one. Because the company now owns both organizations, it can also ask its account team about linking them, which is the way to move conversations between your own organizations.